Version 0.1.0-alpha.1 of the Anthropic Ruby SDK (anthropic-sdk-ruby), released on 2025-04-08, set Ruby 3.1 as the minimum supported Ruby version. Its release notes described 3.1 as the oldest non-EOL version, meaning the oldest Ruby release that had not yet reached end of life. The bump appeared among the breaking changes for this alpha release, because projects on a Ruby version older than 3.1 fell outside the range that the SDK supported.